**Q: If Anthropic ships a newer Claude API version tomorrow, will my PHP service start using it automatically? And if not, how do I opt in?**

It won't switch by itself. Every request to the Claude API uses an API version, and with the Anthropic PHP SDK that version is tied to the SDK's major version: your requests use whichever API version was current when that major version was released.

To move to a new API version, upgrade to a new major version of the PHP SDK. For example, SDK version 1.0.0 is the first to use API version `2026-10-21`, and Anthropic's guide "Migrating to API version 2026-10-21" explains that upgrade. While your service stays on the same SDK major version, it stays on the same API version.